"Claude Code for Semiconductor Teams" is an Anthropic webinar, available on demand, that lists "project-level task execution" among the things attendees will learn about. The session covers what this kind of execution looks like in practice for hardware design workflows. It also covers why working at the level of a project is, in Anthropic's words, "a step change beyond line-level autocomplete." That comparison is Anthropic's own characterization.